"How three YC startups built their companies with Claude Code" is an Anthropic article published on November 17, 2025. It profiles three companies backed by the startup accelerator Y Combinator (YC): HumanLayer from the F24 batch, Ambral from W25 and Vulcan Technologies from S25. Anthropic spoke with all three and presented them as examples of how agentic coding tools such as Claude Code were changing the way YC startups build and scale.